**The `N/M cases` label and in-place rebuilds**

`N/M cases` is the label for a round that is still running, used on custom eval or hillclimb pages built with the `claude-api` skill. A custom page is a hand-scripted HTML view that supplements the report builder's `report.html`. Such a page is rebuilt in place each time a step or round finishes, so the same file is updated and no new file appears per step. Long content on the page starts out collapsed.